**Q: How do I say yes or no to someone's request for more spend using the Claude platform's organization API?**

Send a `POST` to the request's path with either `/approve` or `/deny` at the end. To approve a pending spend limit increase request:

```
POST /v1/organizations/spend_limit_increase_requests/{spend_limit_increase_request_id}/approve
```

To deny a pending one:

```
POST /v1/organizations/spend_limit_increase_requests/{spend_limit_increase_request_id}/deny
```

In both paths, `spend_limit_increase_request_id` is the ID of the request you are deciding. Both endpoints are for requests that are pending. To see the organization's requests, most recent first, call `GET /v1/organizations/spend_limit_increase_requests`.